**`claude plugin validate` and missing component paths**

`claude plugin validate` checks the paths listed under every component key of a Claude Code plugin manifest (`plugin.json`), and one thing it verifies is existence. Each component path must refer to something that is actually there. For one that doesn't exist, the command reports the error `Path not found`. Claude Code doesn't load such a path, and the `/plugin` **Errors** tab shows `<component> path not found: <path>`.